To stop a Claude Code self-hosted runner (public beta, Team and Enterprise plans) from asking Anthropic to serve git, check two places as the first step. One is the runner's command, from which `--use-anthropic-git-proxy` must be deleted. The other is the runner's environment, for example a pod spec or Compose file, where the equivalent variable has to go if you set it. A shell clears it with this command:

```bash
unset CLAUDE_RUNNER_USE_GIT_PROXY
```

Together these edits remove the Anthropic git proxy setting.